**Reading back an earlier conversation in TypeScript**

To see what the user and the assistant said in a past session, an application built on the TypeScript Agent SDK needs that session's UUID, which `listSessions()` can supply. Passing the UUID as the required `sessionId` argument to `getSessionMessages()` loads the messages from the transcript. The return type is `Promise<SessionMessage[]>`, and the `GetSessionMessagesOptions` argument may be left out.

```typescript
import { listSessions, getSessionMessages } from "@anthropic-ai/claude-agent-sdk";

for (const session of await listSessions({ limit: 3 })) {
  const messages = await getSessionMessages(session.sessionId);
  console.log(session.summary, messages.length);
}
```